The Spend by tag report in Claude Enterprise, which groups spend by codes such as a cost code, shows amounts after the organization's discount and before credits. Those amounts may not match the invoice, and figures for past months can still change. The report also leaves out usage covered by seats, so a project whose work runs mostly on seats may show little or no spend.